To switch sandboxes over to the `cma-egress` proxy in a Kubernetes install of self-hosted Claude Managed Agents, first look up the server's two Service names with `kubectl -n cma-server get svc`; fresh installs show `cma-server` and `cma-server-egress`. Enter them as `serverService` and `serverEgressService` in a new `egress.gateway` block of `cma-values.yaml`, and set `egress.mode` to `gateway`. The upgrade below also brings back the dispatcher that was scaled down to remove old sandboxes:

```bash
helm upgrade cma kubernetes/chart --namespace cma -f cma-values.yaml --wait
```